**What the workflow-hardening check catches, and what is left to the author**

In the GitHub repository anthropics/claude-agent-sdk-typescript, the workflow `.github/workflows/workflow-hardening.yml` checks the protections placed on GitHub Actions jobs that call Claude. The repository's CLAUDE.md describes both its reach and its blind spot.

| Situation | Result according to CLAUDE.md |
|---|---|
| A job that runs the Claude Code action breaks the egress-firewall runner or auto permission mode protection | The check fails |
| A job that mentions `ANTHROPIC_FEDERATION_RULE_ID` breaks either of those two protections | The check fails |
| The network allow list is missing or empty | The check fails |
| The allow list is not `mode: enforce` | The check fails |
| The allow list names a host with `*` | The check fails |
| A job calls Claude some other way | The check cannot see it |

The egress-firewall runner is the GitHub-hosted runner that filters a job's outbound traffic, and auto permission mode is the `--permission-mode auto` flag. The allow list is the file `.github/egress-firewall.yaml`, and its `mode: enforce` setting is what makes the firewall block hosts that are not allowed, which is why CLAUDE.md says to keep it.

The last row of the table is the reason CLAUDE.md asks for new workflows to be checked by hand as well. A passing check says nothing about a job that neither runs the Claude Code action nor mentions `ANTHROPIC_FEDERATION_RULE_ID`.

Apart from its description of the check, CLAUDE.md gives coding agents two further instructions: each workflow's `permissions:` block stays minimal, and workflow logs never show printed tokens or environment variables.